To give NVIDIA OpenShell's maintainers problems they can confirm and fix, the openshell-policy reference implementation keeps a written record of what went wrong when it ran against OpenShell. Each problem is described in four parts: the thing that was run, the result, the expected result, and the repository's interim handling. Those workarounds are temporary by design, since an upstream fix makes the matching one removable. The record lives in the anthropics/claude-quickstarts repository on GitHub, at `managed-agents/self-hosted-sandboxes/openshell-policy/ISSUES.md`.